Priya builds a travel assistant in Python on the Claude API. She has already turned her tool definitions into vectors, and now she has to decide how to process an incoming request such as "I need to check the weather" so it can be compared with them.

The Claude Cookbook recipe "Tool search with embeddings" (published November 24, 2025) answers this in `search_tools(query, top_k=5)`. An embedding is a vector that captures the meaning of a text. The function embeds the natural-language query with the same SentenceTransformer model, all-MiniLM-L6-v2, that embedded the tool definitions. The query and the tools therefore land in one vector space, where closeness can be measured.

```python
# once, for the library
tool_embeddings = embedding_model.encode(tool_texts, convert_to_numpy=True)

# inside search_tools(query, top_k=5)
query_embedding = embedding_model.encode(query, convert_to_numpy=True)
```

Here `tool_texts` holds a readable text version of each tool, and both calls go through one `embedding_model` object.